# Worked example: telling apart the "idled" events in Claude API webhooks

A developer building a session dashboard on Claude API webhooks (beta) finds three event names containing the word "idled" and needs to know what data each one brings.

**Step 1: place each name in its group.** `session.idled` belongs with `session.created`, `session.pending`, `session.running`, `session.requires_action`, `session.archived` and `session.deleted`. `session.status_idled` is a different event type, one of four status events along with `session.status_rescheduled`, `session.status_run_started` and `session.status_terminated`. `session.thread_idled` is a session thread event, grouped with `session.thread_created` and `session.thread_terminated`.

**Step 2: derive the type names.** Event data types follow `BetaWebhook<Resource><Event>EventData`, the pattern that pairs `session.requires_action` with `BetaWebhookSessionRequiresActionEventData`.

| `data.type` | Data type |
|---|---|
| `session.idled` | `BetaWebhookSessionIdledEventData` |
| `session.status_idled` | `BetaWebhookSessionStatusIdledEventData` |
| `session.thread_idled` | `BetaWebhookSessionThreadIdledEventData` |

**Step 3: check the ID fields.** All three carry `session_id`, the ID of the session that triggered the event. The thread event adds `session_thread_id`, which says which session thread it refers to. The `data` object of such a payload looks like this:

```json
{
  "type": "session.thread_idled",
  "organization_id": "<organization id>",
  "session_id": "<session id>",
  "session_thread_id": "<session thread id>",
  "workspace_id": "<workspace id>",
  "id": "<session id>"
}
```

**Step 4: choose the match.** A test for names ending in `idled` would merge all three types, and a thread's event would be counted as the session's. The dashboard therefore compares `data.type` against the full name and keys thread rows by `session_thread_id`.